**Skipping Google's account chooser in a federated sign-in**

In-app Google sign-in for Claude Desktop on 3P always begins at Google's authorization endpoint, even after an administrator federates it through Cloud Identity to Microsoft Entra ID, Okta, Ping, or an in-house SAML identity provider. To bypass Google's account chooser and land users directly on the federated provider with their identity pre-filled, the administrator of a Google Cloud's Agent Platform (formerly Vertex AI) deployment can add one optional key: `inferenceVertexOAuthLoginHint`.